**I have IDs starting with `fdis_`, `svac_` and `wrkspc_`. Which field does each one go in for a GitHub Actions federation rule?**

In an Anthropic Workload Identity Federation rule, the `fdis_...` ID identifies the federation issuer and goes in `issuer_id`. The `svac_...` ID belongs to the service account and goes in `target.service_account_id`, with `target.type` set to `service_account`. The `wrkspc_...` ID goes in `workspace_id`. This example rule, named `gha-main`, shows all three:

```json
{
  "name": "gha-main",
  "issuer_id": "fdis_...",
  "match": {
    "subject_prefix": "repo:your-org/your-repo:ref:refs/heads/main",
    "audience": "https://api.anthropic.com",
    "claims": {
      "repository_owner": "your-org"
    }
  },
  "target": {
    "type": "service_account",
    "service_account_id": "svac_..."
  },
  "workspace_id": "wrkspc_...",
  "oauth_scope": "workspace:developer",
  "token_lifetime_seconds": 600
}
```

It also sets `oauth_scope` to `workspace:developer` and `token_lifetime_seconds` to 600. Adjust `match` so that it covers only the workflow runs you intend to trust.